**Why do `/code-review` results come back as plain text in my terminal but as a findings list in the desktop app?**

Claude Code reports them differently depending on where the review runs. In a terminal session, where `/code-review` runs as a forked subagent, Claude writes the findings as text in its reply. A `-p` run with text or JSON output also gets them as reply text.

A host application can request the findings list, and the desktop app is one that does. In that case Claude reports through the `ReportFindings` tool in place of reply text. The host's request applies at every effort level, so changing effort won't switch the format.